The brand-review skill in the marketing plugin of Anthropic's knowledge-work-plugins repository ends with an "After Review" step. It tells Claude to ask "Would you like me to:" and then offer four options: revise the full content with the suggestions applied, focus on fixing just the high-severity issues, review additional content against the same guidelines, or help document the brand voice for future reviews.